Claude's connector file transfers, the feature for sending files to supported connected apps and saving files from them, are generally available on five surfaces: the web, Claude Desktop, iOS, Android, and Claude Code. One exception applies to the last of these. Claude Code on the web is excluded from the general availability, even though both the web and Claude Code appear in the list.